Hana announced a new brand-voice skill to the company on Monday and wants to know how many colleagues switched it on. Her first query covered the whole week, split by team, and the column she needed came back empty.

The field is `enable_count` in the Claude API's Get Skill Usage response (Claude Enterprise plan, API key with `read:analytics`). It is the org-wide number of distinct accounts that enabled the skill on the requested day, for claude.ai only, and the skill analog of plugin `install_count`. It is null in three cases: enable reporting is off for the organization; the request scopes to `user_id`, `rbac_group_id` or `product` through `group_by[]` or `filter[]`; or the request uses `starting_date`/`ending_date`, since summing days double-counts members who enable the skill on several days. Hana should ask for one unscoped day:

```http
GET /v1/organizations/analytics/skills?date=2026-05-04
```